`anthropic[aws]` is the Python package for Claude Platform on AWS, and its platform-specific client, `AnthropicAWS`, is in beta. That client replaces `AnthropicBedrockMantle` for teams leaving `bedrock-mantle`, and `AnthropicBedrock` or the Bedrock SDK for teams leaving `bedrock-runtime`.

```python
from anthropic import AnthropicAWS

client = AnthropicAWS()
```

The packages for other languages are TypeScript `@anthropic-ai/aws-sdk`, C# `Anthropic.Aws`, Go `github.com/anthropics/anthropic-sdk-go/v2/aws`, Java `com.anthropic:anthropic-java-aws`, PHP `anthropic-ai/sdk`, Ruby `anthropic`, and Rust `anthropic --features aws`.